**Q: I assumed that listing a model in Claude Code's `modelPicker` approves it for use, even if it's missing from our allowlist. Is that right?**

That assumption is wrong. `modelPicker` (v2.1.242 or later) lists the rows that the `/model` picker offers, but an `availableModels` allowlist still applies to those rows. Writing a model into `modelPicker` doesn't get it past the allowlist.

Take care when you add a listed model to `availableModels` to fix this. A specific model ID in the allowlist narrows the wildcard entry for that model's family, so the change affects more than the one row. Check how the new ID merges with your existing family entry before you deploy it.